**In Managed Agents, my agent writes its own workflow. I figured peeking at that workflow is a free lookup and optional anyway. True?**

Neither part holds. With dynamic workflows in Managed Agents, the agent starts workflow runs, and the workflow that it writes starts the agents for each run. Those agents spend tokens, so the workflow matters to your cost. Read it before you change the agent or your application code.

Reading the workflow is itself a paid model call. Treat it like any other billed step in a cost review and get approval for it first. When you profile a Managed Agents project, begin by asking whether the agent starts workflow runs at all. If it does, reading the workflow comes ahead of any edits.